The ticket-triage skill in Anthropic's customer-support plugin closes its list of triage best practices with advice to flag patterns. When the same issue shows up repeatedly across support tickets, the pattern itself should be escalated. This holds even if the individual tickets are low priority on the skill's scale, which runs from P1 (Critical) to P4 (Low).